**Greenhouse sensors named after their addresses**

A greenhouse monitoring service connects Claude to sensor data through the MCP connector. To avoid inventing labels, its code reuses each server's host and port as the server name, which gives names like `localhost:8080`. One hand-named server is called `soil_probe-2`. The service is moving from Claude Sonnet 5.5 to Claude Sonnet 5.6.

Claude Sonnet 5.6 returns a 400 error for some server names that Claude Sonnet 5.5 accepts. The name `localhost:8080` fails because it contains a colon, so that server must be renamed. The name `soil_probe-2` needs no change, since it is short and uses only ASCII letters, digits, hyphens, and underscores.

Any other name, such as a long one or one with accented letters, should be tested against Claude Sonnet 5.6 and renamed if the API rejects it.